**`BetaComputerRightClickInput`**

`BetaComputerRightClickInput` is the input object for the `right_click` action in the computer toolset of the Claude API's beta Messages reference. It describes a click of the right mouse button at the specified (x, y) pixel coordinate. The `coordinate` value can be left out, in which case the right button is clicked at the current cursor position.

```
BetaComputerRightClickToolUseBlock
  input: BetaComputerRightClickInput
  name: "right_click"
  toolset_name: "computer"
```